`client.beta.sessions.threads.events` gives access to the events of a single thread in a Claude Managed Agents (beta) session. A thread is the context-isolated event stream of one agent, such as a subagent. The `list` method calls `GET /v1/sessions/{sid}/threads/{tid}/events`, and the `stream` method calls `GET /v1/sessions/{sid}/threads/{tid}/stream`. In Python:

```python
client.beta.sessions.threads.events.list(thread_id, session_id=session_id)
client.beta.sessions.threads.events.stream(thread_id, session_id=session_id)
```

Both take the thread id as the first argument.